**Q: My manager asked how much code the team is producing with Claude Code. Does the analytics API report deletions too, or is it only a count of new lines?**

It reports both, as separate numbers. The Claude platform's beta organization Analytics API includes an object called `BetaAnalyticsLinesOfCode`, which describes lines of code added and removed via Claude Code. It has two fields:

```
added_count: number
removed_count: number
```

`added_count` gives the lines of code added, and `removed_count` gives the lines of code removed. Since the object keeps the two figures apart, you can show your manager additions and deletions side by side.